Linked organizations in Anthropic's Verification Portal share one acceptance of the terms for offering zero data retention (ZDR) to end customers, a company's own customers. When the company offers ZDR from more than one organization and they are linked, an admin accepts once, in an organization on the Claude API. That acceptance covers every linked organization set to **Customer use**. HIPAA-ready organizations are the exception and are not covered by it.